**Spotting a budget pause while the session waits on you**

A Claude Managed Agents session (beta) is showing `requires_action`, a dynamic workflow run has gone idle, and you need to know whether the budget is responsible. The run's `workflow_run.status_idle` looks the same for a budget pause and an interrupt. The usual check, `budget_reached` in the session's `stop_reason`, isn't available while `requires_action` is reported. Two checks remain. Set the session's `usage.list_cost` against its budget, or search for a thread-level event with `stop_reason` `budget_reached`, which is named `session.thread_status_idle`.